**What does breakdown-to-next-report do when the evidence is thin, say a brand-new machine, notes that only say "fixed," or a blurry photo?**

This Claude for Manufacturing skill gives Claude a separate instruction for each case. A new machine with no history calls for falling back to the manual and to sibling assets of the same model. Where close-out notes (the technician's free-text account of a job) are terse or useless, Claude is to report the coverage honestly and avoid reading too much into a word like "fixed." With ambiguous photos, the instruction is to describe what is visible and to refrain from asserting a diagnosis from an unclear image.